**`agent.thread_context_compacted` and the `span.model_request_*` events**

Three Claude Managed Agents event types describe context handling and inference. `agent.thread_context_compacted` signals that the conversation context was compacted. `span.model_request_start` marks that model inference started, and `span.model_request_end` marks that it completed. The compaction event belongs to the `agent.*` namespace, while the two inference markers belong to `span.*`, so a handler that filters on a single prefix will not see all three.